**Q: I set a `/goal` in Claude Code, kicked off a long background job and went to lunch. When I got back, Claude had checked on the job three times and then gone quiet. Did something break?**

That matches a deliberate limit. Claude Code 2.1.246 (August 25, 2026) changed `/goal` so that an idle session starts at most three check-ins on long-running background work per goal. A check-in is Claude looking in on that background work while the session is otherwise idle. After the third one, the idle session starts no more until it hears from you. Your next message allows three more, so sending a message when you return lets the check-ins continue. The count of three applies per goal.